Real tools often delegate to objects the program already owns, for instance a database client or a wrapper around another API. The Claude API's Java SDK allows this in its tool runner (beta) because the code that runs a tool is a lambda. Construct the object, then call it from the lambda. In this example `OrderService` and `FindOrder` are the application's own classes, `status` returns a string, and the input class and lambda are joined by `BetaRunnableTool.of`.

```java
OrderService orders = new OrderService();

BetaRunnableTool findOrder = BetaRunnableTool.of(
    FindOrder.class,
    input -> BetaToolResultBlockParam.Content.ofString(
        orders.status(input.orderId)));
```